**Q: I want to send a Claude Doc to someone at another company. Will they have to sign up for Claude just to read it?**

In most cases, no. Anthropic announced in the Claude changelog on Dec 14, 2026, in an entry filed under the Artifacts feature, that most new Claude Docs shared with the "Anyone with the link" option now open for people who don't have a Claude account. A reader outside your organization can follow the link and read the doc without creating an account first. Two words in that announcement set its scope: it covers "most" docs rather than every one, and it speaks of new docs. For the case you describe, choose "Anyone with the link" when you share the doc.